The earnings-analysis skill in Anthropic's financial-services repository has a mandatory date check between gathering materials (Step 2) and extracting key metrics (Step 3). It has five items. Today's date is written down. The earnings release date is within 3 months of today. The earnings call transcript date matches the release date ±1 day. The 10-Q or 10-K filing is for the same quarter as the release. All materials show the same quarter, for example all saying "Q3 2024" rather than a mix.